**Does the level in ReportFindings prove what effort a review ran at?**

*I log `level` from each `ReportFindings` call in my TypeScript Agent SDK pipeline as the effort the code review actually used. That's verified by Claude Code, right?*

It isn't. In `ReportFindings`, the tool that reports code-review findings as a structured list (Claude Code v2.1.196 or later), `level` holds the effort level that Claude reports for the review. Claude Code makes no comparison between that value and the level the review ran at, so the two can differ. Log it as a reported value.

```typescript
level?: "low" | "medium" | "high" | "xhigh" | "max";
```

The field is also optional, so your logging code has to handle calls that leave it out.